**Q: I read that Claude Enterprise MCP tunnels renew their server certificate daily. Ours went in with `kubectl apply`. Can I drop renewal from my to-do list?**

Keep it on the list. Every `kubectl apply` install uses the certificate option called your own server certificate, and the check for automatic renewal doesn't apply to that option. It covers installs on the setup token or your own CA options.

With your own server certificate, you set the expiry date of the certificate and of the certificate authority (CA) behind it. Before those dates, you renew the server certificate and replace that CA yourself. Set a reminder for each, since requests through the tunnel fail when either expires, and the 30-day warning on the tunnel's page in claude.ai never covers the server certificate.